**Quick Python script needed: print when my scheduled Claude agent failed to start, and why.**

Each trigger attempt of a Managed Agents scheduled deployment (beta) is stored as a deployment run, and the Python SDK can filter those with `has_error=True`:

```python
for run in client.beta.deployment_runs.list(
    deployment_id=deployment.id,
    has_error=True,
):
    print(run.created_at, run.error.type, run.error.message)
```

That prints the timestamp, the error category and the message for every failed trigger.

Drop `has_error` to get the whole history, successes included. In that case `run.session_id or run.error.type` gives one value per run: the session ID when a session started, and otherwise the error type.

```python
for run in client.beta.deployment_runs.list(
    deployment_id=deployment.id,
):
    print(run.created_at, run.session_id or run.error.type)
```